`rules.golden.json` is the hand-written ruleset for the synthetic ad policy in the Claude Cookbook guide "Content policy enforcement with Claude". The ruleset that Claude compiles from the same policy (the compilation step uses Opus) typically covers the same clauses. It often relies more on derived fields, which are values the model judges during extraction. For instance, it judges "has a responsible-drinking message" semantically where a brittle regex could have been used. That is arguably better, yet it shifts more of the enforcement onto model judgment. Because the rules are an artifact, their owner can review the trade-off.